**Q: New to Claude for Government here. One of my users is in three directory groups. Do the Config settings from all three get merged?**

No, nothing is merged across groups. Each person receives the settings of a single directory group: the highest-priority group they belong to that has any configuration. The remaining groups are ignored for that person. A group counts as having configuration for someone as soon as any setting is set or locked for it, whether as a tenant-wide group setting or as an organization group setting in that person's own organization. So if your user's top-ranked group has nothing set or locked in either place, Claude for Government skips it and uses the next group in priority order that does.